**Saved preferences in project memory versus project instructions**

Project memory is where Claude saves, on its own, the coordination preferences you state in a Claude Code project conversation, and it follows them in later cloud threads (the cloud sessions it starts per task). They are instructions Claude keeps to rather than enforced settings, so "Run at most two threads at a time" isn't a hard cap. Project instructions, the brief every thread starts from, are the place for a preference you want worded exactly and applied to every thread from the start. Projects are in public beta on Pro, Max, Ultra, Team, and Enterprise plans.